**Stable or newest: choosing a Claude Code cask in Homebrew**

A Homebrew user who wants new Claude Code versions the moment they ship should pick the cask on the latest channel, named `claude-code@latest`. Someone who would accept a lag of about a week, in exchange for skipping releases with major regressions, wants the stable channel. That one is served by the cask called `claude-code`, which the command `brew install --cask claude-code` installs. Whichever is chosen, upgrades have to be run manually.